**How to Run the `memo` Skill in the legal-clinic Plugin**

These steps describe a run of the `memo` skill from legal-clinic, the law school clinic plugin in Anthropic's anthropics/claude-for-legal repository. The skill scaffolds a memo in IRAC form (Issue, Rule, Application, Conclusion).

1. **Invoke it.** Type the command below. You may add an optional argument naming a specific issue to focus on.

```
/legal-clinic:memo
```

2. **Expect context to load.** Claude is instructed to read `~/.claude/plugins/config/claude-for-legal/legal-clinic/CLAUDE.md` for the clinic's practice areas, jurisdiction and supervision style. The facts come from the intake summary and case notes.

3. **Know which teaching posture applies.** The skill consults your supervisor's guide at `~/.claude/plugins/config/claude-for-legal/legal-clinic/guides/<practice-area>.md` and looks for `pedagogy_posture`, which is `guide`, `assist` or `teach`. When the guide is missing, or exists without a posture, `guide` is used.

4. **Follow the memo's order.** The workflow frames the issues as questions and then scaffolds IRAC for each, with RESEARCH NEEDED in the Rule, STUDENT ANALYSIS prompts in the Application and an empty Conclusion. After that it covers strengths, weaknesses and open questions, and adds a research gaps summary.

5. **Read the mode line.** Under every posture the output contains this statement, with the brackets filled in:

```
**Pedagogy mode: [assist/guide/teach]** — set by your supervisor's guide. This means I [description of what the student did vs what the skill did].
```

The line tells you, and anyone reviewing the memo, which posture was in force and how the work was divided between you and the skill.